`federation_issuer_id` is the single path parameter of the Claude API's Archive Federation Issuer endpoint. It is a string holding the ID of the federation issuer to archive, such as `fdis_01SDCCSbTxrXDpWc1phhtcfK`, and it fills the placeholder in `POST /v1/organizations/federation_issuers/{federation_issuer_id}/archive`. The endpoint also accepts an `anthropic-version` header, which is a string and is optional.